**Registering a customer's bucket without the Console**

To register a customer-held bucket programmatically, send one Admin API request that carries the customer's user profile ID. Registration is the only moment when that ID is accepted, and a bucket that lacks it can receive data from other customers. A Go or C# program sets `UserProfileID`, a PHP program sets `userProfileID`, and a Java program sets `userProfileId`. All of them correspond to `user_profile_id`. For Enterprise Frontier Safeguards (EFS) on Claude Platform, the request goes to:

```
POST /v1/organizations/external_storage
```